**Q: I built my first chat app on Claude through Google Cloud's Vertex AI. Testers keep telling me it looks frozen after they hit send. Nothing crashes and the answer eventually shows up. What's going on?**

Your app is most likely waiting for the whole answer before it shows anything. A response from Claude can take 10-30 seconds to generate. In a typical chat setup, your server sends the user's message to Claude, waits for the complete response, and only then passes something back to the client. For that entire stretch, the user stares at a loading spinner with no feedback that anything is happening. The fix is response streaming, in which text reaches the user chunk by chunk while Claude is still generating it.